**Verifier agents in the Claude Security plugin**

Verifier agents are independent agents that analyze findings during a Claude Security plugin scan in Claude Code. A finding reaches the report only after they have analyzed it, and this keeps reports short and worth reading. Verification doesn't make results repeatable, though. Scans are nondeterministic, meaning two scans of identical code can surface different findings, so run scans regularly.